**Q: Why is the walkthrough in the claude-quickstarts OpenShell demo called `setup-skill.md` and not plain `skill.md`? Can I still use it as a Claude Code skill?**

The name avoids a clash with `ant apply .`, the command that creates the demo's self-hosted environment and agent from files in the directory. That command takes a directory holding a `skill.md` file for a skill resource, so the walkthrough is named `setup-skill.md` instead.

The file is the setup guide Claude Code follows, and it also indexes NVIDIA OpenShell's policy reference. To load it as a skill in any session, copy it to `~/.claude/skills/openshell-sandbox/SKILL.md`. Even after the copy, it still runs from the demo directory, `managed-agents/self-hosted-sandboxes/openshell`.